**Filing an extra ticket with Claude Tag**

Claude Tag can add tickets after its first pass on a call transcript. When someone in the thread raises a new task and names an owner for it, ask Claude to file it. Claude then posts the link to the ticket in the thread. As with any ticket request, ask only if Claude's tracker connection in that channel can create tickets.